**What the Bitmovin connector lets Claude users do**

The Bitmovin connector, according to Bitmovin's listing in the Claude marketplace, brings the Bitmovin platform into Claude for a range of tasks. The listing names six of them: analyzing Observability data, getting insights on ad performance, streaming video with Player, managing Encoding jobs, running Stream Lab tests and managing support tickets. It adds "and much more" after these. Observability, Player, Encoding and Stream Lab are parts of Bitmovin's platform.